**Q: How do I manage Grafana folders over the API, and can I remove a folder together with its alert rules?**

You can: `DELETE /api/folders/{uid}` takes the param `forceDeleteRules=true`, which also deletes the alert rules inside the folder. The grafana-api skill in Anthropic's claude-tag-plugins repository covers the other operations too. `GET /api/folders` lists folders with `limit` (default 1000, acting as page size), `page`, and `parentUid` for nested folders. Creating and updating use these bodies:

```
POST /api/folders
{"uid":null,"title":"...","parentUid":"..."}

PUT /api/folders/{uid}
{"title":"...","version":N,"overwrite":bool}
```

The create call accepts `uid`, `title` and `parentUid`, while the update call accepts `title`, `version` and `overwrite`.